**The analyzer's place beside a background eval**

The analyzer is a subagent that the main session of `/claude-api hillclimb` can spawn, when useful, while an eval is still running, and the loop uses no other subagent. The eval runner itself is never wrapped in an `Agent`. Since scoring a Claude-powered app takes anywhere from minutes to hours, the runner goes out as a background `Bash` command instead. That arrangement leaves the main session free to respond to whatever the user asks until the completion notification arrives.